The link `vscode:extension/anthropic.claude-code` is the direct way to install the Claude Code extension in VS Code:

```
vscode:extension/anthropic.claude-code
```

Open it, and a page for the extension appears. Click **Install** on that page. The extension, which adds a Claude chat panel next to your files, needs VS Code 1.94.0 or later. Once it is installed, open Claude Code and sign in.